Domain Driven Design is a plugin listed in the Claude marketplace on claude.com, at the address claude.com/marketplace/plugins/domain-driven-design. Its listing credits it as "Made by Lex from SigmaStudioz" and carries the label "Anthropic verified". The maker of the plugin is therefore Lex from SigmaStudioz, while Anthropic's name appears on the listing through that verification label.